Before a quarterly review with an important customer, Mei, a customer success manager, usually scrolls through weeks of email trying to remember what was raised and what was left open.

She can ask Claude in Chrome to do that reading. The extension lets Claude read and navigate web pages, including Gmail when it is open in a tab and she is logged in. For important calls, Claude can summarize her recent correspondence with the meeting's contacts, which brings out what has been discussed and what might come up. After Claude has reviewed her calendar, she follows up with a request like this:

```
For the Acme meeting, can you summarize the last few email threads I've had with them? I want to know what's been discussed recently and what they might bring up.
```